A batch action, in the Claude API, is a turn in which Claude returns several member tool calls of the computer use tool or the browser use tool. Its handling is fixed. The application executes the calls sequentially, follows the order in which they appear, and stops at the first failure. For the calls that get skipped, each of the two tools specifies the exact text to send back. General parallel tool use, by contrast, leaves execution order to the developer.